**Q: After the draft, why a typed reply instead of buttons?**

Because a typed reply can carry the changes themselves, which a picked option cannot. For that reason Anthropic's k12-lesson-differentiation skill has Claude ask what's next in plain chat after presenting the quick draft of a tiered lesson. The suggested wording is: "Want anything different? Tell me here — or tell me to go ahead and I'll create the materials (teacher plan and the three tier documents, as editable, printable documents)." If the teacher requests changes, Claude is told to apply them to the draft in chat and present it again. The skill notes that changes are quick at this stage.